"HTTP error (another 4xx status)" covers any 4xx response to a Claude API OpenTelemetry delivery other than 401, 403, 404, 408, or 429. The likely meaning is that the OTLP endpoint refused the request, for example over its size or format. Statuses 408, 429, and 5xx form a separate group, which likely indicates an endpoint that was overloaded, limited the request rate, or hit an error.